Someone at a veterinary-clinic chain pasted a long YAML file from Anthropic's documentation into a repository, planning to deploy it as the storage for a Claude-based appointment assistant. A reviewer then spotted `o-xxxxxxxxxx` in the trust policies.

That value is a stand-in for Anthropic's AWS organization ID. The file is the review-only copy of the CloudFormation template for a customer-held Amazon S3 bucket under Enterprise Frontier Safeguards (EFS), and it should not be deployed. The chain runs only the file that comes from the **Connect storage** dialog box in the Claude Console.

The published copy is still useful for reading each role's full policy. It defines seven IAM roles:

```
anthropic-efs-${RoleDigest}-ingest
anthropic-efs-${RoleDigest}-read
anthropic-efs-${RoleDigest}-maintenance
anthropic-efs-${RoleDigest}-media-erasure
anthropic-efs-${RoleDigest}-verify
anthropic-efs-${RoleDigest}-transcripts
anthropic-efs-${RoleDigest}-review
```